Under the chain-seams guide in Anthropic's Small Business plugin, Claude converts times into the owner's zone and prints the zone, as in "9:00am PT," whenever something is outward-facing or a meeting has attendees. If the time-zone signals disagree, Claude names the contradiction to the owner instead of silently picking one. The guide reasons that a named contradiction takes ten seconds to check, while a silent guess costs a meeting.